**Q: If I put `sandbox.enabled: true` in my Claude Code settings, the sandbox has always either worked or told me it couldn't, right?**

Not always. Before Claude Code 2.1.78, there was a case where `sandbox.enabled: true` was set but the sandbox's dependencies were missing, and the sandbox was then disabled silently. Version 2.1.78 fixed this and labeled the change a security fix: in that situation Claude Code now displays a visible warning at startup. If you want Claude Code to exit with an error when the sandbox is enabled but cannot start, instead of running unsandboxed, version 2.1.83 added the `sandbox.failIfUnavailable` setting for that.